**GitHub triggers and tasks that open project threads**

A GitHub trigger normally starts a Claude Code cloud scheduled task (formerly a routine, in research preview) when a matching repository event occurs. It has an exception: if each run of the task opens a new project thread, GitHub events can't start that task. Such a task needs a schedule trigger, which runs on a recurring cadence or once at a future time, or an API trigger, which runs on an HTTP POST to the task's endpoint.